**Questions and Answers: Offers and Paperwork in the Turbooffice Plugin**

*What is the Turbooffice plugin?*
It is a Claude marketplace plugin, with a connector to turbooffice.ai, for working real estate deals in TurboOffice from Claude. Offers, contracts, documents, tasks and what each deal still needs all fall within its scope.

*Which skill changes the terms of an offer?*
The contract skill does, provided the offer already exists. It covers that offer and everything done to it afterward. The wording of the request does not decide the matter: a change to the terms is contract work whatever the user calls it. An example is "move closing on the Brooks contract to Aug 19".

*Does it matter which side wrote the offer?*
No. The contract skill covers existing offers from the user's side and from the other party's side alike.

*Where do disclosures, addenda and repair requests come from?*
They come from the brokerage's form library, through the forms skill. That skill is limited to forms that no other skill in the plugin composes. Touring agreements, agency agreements and the brokerage's own forms are further examples.

*Can an offer be ended or a contract recorded without the user's approval?*
No. Both actions wait for the user to approve them, and the same holds for sending paper out for signatures and for voiding paper that is already out for signatures. The approval requirement matters because the plugin's tools are able to change deals as well as read them, and can email the user's clients and teammates.